**How a Small Business plugin skill finds country, currency and year end**

Skills in Anthropic's Small Business plugin need three locale values. The plugin's currency and locale rule says where they live and how to fill them in.

**1. Know the fields.** The `smb-onboard` skill records them in the `## Business context` block: Country (a two-letter ISO 3166 code such as GB or NZ), Currency (the ISO 4217 code the business invoices in) and Financial year end (a day and month, such as 31 March).

**2. Read the ledger before asking.** When a ledger connector is live, use its organisation record:

- QuickBooks: `company_info`
- Xero: `get_organisation_info` and `get_organisation_financial_year`
- MYOB: `myob_get_financial_year_dates`
- NetSuite: `ns_getSubsidiaries`
- Zoho Books: `get_organization`

Field names vary between connectors, so pull what is exposed and ask only for the remainder.

**3. Handle two special cases.** NetSuite's subsidiary record supplies country and base currency, but the year end comes from the accounting-period setup, so ask for it if the connector does not expose it. Zoho Books returns `country_code`, `currency_code` and `fiscal_year_start_month`. The last is a zero-based month index in which `0` is January, and the year end is the last day of the month before that index.

**4. Ask once if the values are absent.** Put a single question to the owner: "Which country is the business in, and what currency do you invoice in?" Store the reply in the block so it is never asked again. An owner who is mid-task and would rather store it later still gets the deliverable, run with that answer for the session.

**5. Do not infer from the vendor.** A Xero org is not automatically Australian, and a QuickBooks company is not automatically American. Read the record or ask.